Output that fails to match its schema is rare, and it doesn't always surface the same way. On models later than Claude 5.5 the stop reason `schema_enforcement_failed` can report it, yet some streams finish with an API error in this case. That happens in message threads, which the beta tool runner in the Claude SDKs picks by default where they're available. Running the tool runner without a thread is also possible.